A game studio's coding agent, built on Claude Sonnet 5.5, keeps ending its replies early. The developer sized the output limit by looking at the visible text of typical answers, and the numbers seem to leave plenty of space.

The missing piece is thinking, the reasoning that Claude does before answering. On Claude Sonnet 5.5, thinking tokens count toward `max_tokens` even when the thinking content isn't returned, so a limit based on visible text can be too small. The Messages API limit needs room for both the thinking and the reply.

For agentic coding, set it to 128,000, the most that Claude Sonnet 5.5 allows, and stream the response. In the Python SDK the arguments are:

```python
model="claude-sonnet-5-5",
max_tokens=128000,
```

The Java and PHP SDKs name the field `maxTokens`, while C# and Go use `MaxTokens`.